**Q: 401 on my test call to our Claude Code gateway. Bad key on my end?**

Possibly, but first work out who returned the `401`, since an LLM gateway for Claude Code and the provider behind it check different credentials.

A `401` from the gateway concerns the key you sent. Check that key, and if your gateway reads the `x-api-key` header, send it there. The standard minimal request to `/v1/messages` sends it as `Authorization: Bearer <gateway-key>`.

A `401` from the provider means the gateway's provider credential is wrong or expired. That credential is the one configured on the gateway for forwarding upstream, and it never appears in your command, so the correction belongs on the gateway.